The ad-manager skill of Anthropic's Small Business plugin pairs its advice to wait out one bad week with a trigger named ahead of time. Its model response says that cost per lead staying above a stated level for three straight weeks counts as a real change that warrants action. The illustrative line reads: "If it stays above USD 70 for three straight weeks, that's real and we act." USD 70 is a sample figure chosen for that example account, whose average cost per lead was USD 54.